An omitted `Thinking` property on `MessageCreateParams` means different things on different Opus versions in the Anthropic C# SDK. On Claude Opus 4.8 and Claude Opus 4.7, leaving it out meant no thinking. On Claude Opus 5, leaving it out runs adaptive thinking, the mode in which the model decides dynamically when and how much to think. For Claude Opus 5 the omission has the same effect as sending `ThinkingConfigAdaptive` explicitly.